The Tableau plugin is a listing in the Claude marketplace on claude.com. It offers two kinds of work: exploring Tableau content, and generating or modifying Tableau workbooks. Both run through the hosted Tableau MCP server. In the listing's own words, the plugin is there to "Explore Tableau content and generate/modify Tableau workbooks through the hosted Tableau MCP server."